A team manager agreed early in a code migration on which models would do which jobs. Weeks later, during the compile-error rounds, she suspects some agents simply ran on whatever model the session started with. The survey build prompt in Anthropic's Claude Code Migration Kit (`05-survey-build.md`) addresses this case.

Fixers, which patch build errors, run on `[fixer model]`. Reviewers, which check each patch, run on `[reviewer model]`. Both placeholders are filled from the Model plan that was signed off at the feasibility gate. The prompt says that "inheriting the session default is a deviation; log it." So if a fixer or reviewer ran on the session's default model instead of its planned one, the prompt requires Claude to record that as a departure from the plan, and she can look for it among the logged deviations.